Knowledge Base Navigation is a section of the data-context-extractor skill's template in Anthropic's data plugin (anthropics/knowledge-work-plugins). It directs the generated skill to reference files for detailed table documentation: one file per domain, plus dedicated files for entities and for metrics.

```markdown
| Domain | Reference File | Use For |
|---|---|---|
| [DOMAIN_1] | `references/[domain1].md` | [BRIEF_DESCRIPTION] |
| [DOMAIN_2] | `references/[domain2].md` | [BRIEF_DESCRIPTION] |
| Entities | `references/entities.md` | Entity definitions and relationships |
| Metrics | `references/metrics.md` | KPI calculations and formulas |
```